After an intern's script removed one revision of a report-formatting skill, the developer at an accounting-software vendor was puzzled: the intern's AWS policy denied `aws-external-anthropic:Delete*`. The explanation lies in how Claude Platform on AWS maps routes to IAM actions. Removing a single skill version (`DELETE /v1/skills/{id}/versions/{version}`) counts as `UpdateSkill`, not `DeleteSkill`, so the wildcard never matched it. Adding a version (`POST /v1/skills/{id}/versions`) is `UpdateSkill` as well, which means a deny on `aws-external-anthropic:Create*` leaves version creation open in the same way. To close all write routes under `/v1/skills`, the policy has to deny three actions:

```text
aws-external-anthropic:CreateSkill
aws-external-anthropic:UpdateSkill
aws-external-anthropic:DeleteSkill
```